Suppose a Claude Enterprise contract includes Claude Code, and one group's daily work involves no coding. The fact that the contract covers the product doesn't settle whether that group should have it. The admin's test is need and actual use: will this group use the tool, and does its work require it? That is the basis for granting surfaces, the term for places such as Claude chat, Claude Cowork and Claude Code where members work with Claude.